**Interactivity of components in the email agent demo**

Interactivity, as defined by the UI State and Components Specification for the email agent demo in `anthropics/claude-agent-sdk-demos`, means that components can trigger actions with parameters. Components are React views that render UI state (persistent, structured data) in chat, and actions are operations such as accepting a meeting or archiving a thread. The TypeScript `ComponentProps` interface gives each component an `onAction` callback that takes an action ID and a parameter object.

```typescript
interface ComponentProps<T = unknown> {
  state: T;
  onAction: (actionId: string, params: Record<string, unknown>) => void;
}
```